**Worked example: one chat for a whole course**

A bench scientist studying yeast genetics is taking AI Fluency for Scientists (beta) on Claude Academy. Following the course's prompt pattern, which names a role, a field, the person's goal and Claude's goal, she opens claude.ai and writes:

```
I'm a bench scientist and my work focuses on yeast genetics. My goal is to improve the quality of my work using AI. Your goal is to make me a step-by-step plan.
```

After reading the plan, she has a clearer view of what would help. Her own aim is unchanged, so she revises only what she wants from Claude:

```
Actually, your goal is to give me a list of five experiments I can try to use AI to improve the quality of my work, with a clear hypothesis for each.

Base them on what I want from AI: help reviewing my analyses, while I keep the experimental design decisions
```

She renames the conversation "AI Fluency course chat" and pins it in the Claude sidebar so that she can find it easily later. Reusing this one chat works because Claude rereads the entire conversation each time and so keeps track of her five experiments. She knows that if the chat grows very long, Claude will rely on a summary of the earlier parts instead.

Should the exchange start to feel like it is going in circles, the course's advice is to step back and check whether her goals are the right ones.